### Preparing a customer's email for a tool result (Python)

"What should my Python code do to an email body before it goes back to Claude? Messages API, async tools, with slow calls answered later."

Do two things to third-party text. Replace `<` with `&lt;` and `>` with `&gt;`, and add a note to the result saying where the text came from:

```python
def prepare_email(body: str) -> str:
    escaped = body.replace("<", "&lt;").replace(">", "&gt;")
    return "This is the body of an email from an outside sender.\n" + escaped
```

Put the returned string in the `tool_result` block. Skip the escaping for text that Claude must see exactly, such as source code that it edits. Neither step removes the prompt injection risk completely, so risky steps still need checks in your own code.